**Questions and answers for content and site owners: AEO & AI Overview Optimizer**

*What subjects does the plugin address?*
According to its listing in the Claude plugin marketplace, the Automations.app plugin AEO & AI Overview Optimizer has skills for diagnosing visibility, answer-first content, original proof and attribution. It also covers inclusion and preview controls, Search Console AI reporting, query groups, analytics and editorial experiments.

*Which skill handles answer-first content?*
That is `aio-answer-first-rewrite`. Its description covers a limited page section that is supplied to it, and the rewrite is aimed at readers, who should be able to grasp the direct answer, the evidence, the exceptions and the next steps.

*What limits does the rewrite skill observe?*
The listing names two. The rewrite does not sacrifice nuance, and it does not make AI-only ranking promises.

*Which skill deals with inclusion?*
The relevant skill is `aio-inclusion-control-review`. It takes what a site intends regarding participation in Google Search generative AI features and maps that intention to inclusion evidence at the property level, to inheritance and to risks.

*What kind of decision does the inclusion review lead to?*
The listing's phrase is "a reversible owner-reviewed decision." The decision can be undone, and the owner reviews it.

*How do the two skills differ?*
`aio-answer-first-rewrite` acts on the wording of a supplied piece of a page, while `aio-inclusion-control-review` concerns a site's participation in Google Search generative AI features.